Graham heads legal operations at a manufacturer. His attorneys keep sending him links to add-ons written by other lawyers and developers, and he wants one controlled way to find and install them.

Anthropic's Claude for Legal repository answers with the `legal-builder-hub` plugin, which handles discovery and installation of community skills. A skill is a package of domain expertise and step-by-step methods that Claude draws on when relevant. The plugin puts a trust layer around that process, with four parts: watched registries, a QA framework, SHA-pinned updates, and a mandatory trust check before anything lands in the user's environment.

The QA framework runs as a slash command:

```
/legal-builder-hub:skills-qa
```

Because the trust check is mandatory and comes first, a skill that one of Graham's attorneys picks through the plugin is checked before it reaches their setup.